**What the canceling keypress does not do**

`Esc` and `Ctrl+C` have other jobs in Claude Code, but the press that cancels a voice dictation does nothing else. `Esc` discards the dictation without interrupting Claude's response. `Ctrl+C` discards it without clearing the prompt, and that press does not count as the first of the two presses that exit Claude Code. Canceling applies when no panel, question, or permission prompt is open.